A news monitoring service runs its main agent on `claude-opus-5-6` and wants the many workers that skim articles in parallel to use `claude-haiku-5-5`. So far every worker has come up on the main agent's model.

This follows from how dynamic workflows in Claude Managed Agents (beta) choose agents. A workflow run, the background execution of a program that the agent writes, can use inline agents that the workflow defines, predefined agents listed in `workflows.predefined_agents`, or both. With an empty list, the workflow defines them all, and an inline agent takes the model of the agent that the session runs. To get another model, create the skimmer as its own agent and list it. In Python, with `skimmer` as the created agent:

```python
multiagent={
    "type": "multiagent_20261001",
    "workflows": {
        "type": "enabled",
        "predefined_agents": [{"type": "agent", "id": skimmer.id}],
    },
}
```

Amazon Bedrock doesn't support this type.